A shift supervisor walking into the morning meeting wants to know which machine is holding up the line, and scanning a table of asset codes takes longer than she has. The floor view in the daily-production-report skill of the Claude for Manufacturing plugin (GitHub repository anthropics/claude-plugins-official) is meant for this. It redraws the plant's own floor as a clean schematic, with each machine's numbers sitting where that machine stands. The skill's reasoning is that a supervisor reads "the bottleneck is the second machine in Cell B" faster off a map than off a table. The drawing calculates nothing new. It is a view of figures the daily report has already computed, and every number on it is a row of the report's figures block.